A product counsel named Tomás hears in a planning meeting that the mobile team intends to add biometric authentication to the app. He wonders whether his legal tooling has anything suited to this moment, and what he would type to use it.

Anthropic's Legal Productivity Plugin, in the anthropics/knowledge-work-plugins repository, includes a `compliance-check` skill intended for three occasions: launching a feature that touches personal data, handling a marketing or product proposal with regulatory implications, and finding out which approvals and jurisdictional requirements apply before proceeding. Its usage is:

```
/compliance-check $ARGUMENTS
```

The argument hint is "<action or initiative to check>", meaning the user describes what they plan to do. Tomás would write:

```
/compliance-check We're adding biometric authentication to our mobile app
```

The resulting assessment is not legal advice and should be reviewed by qualified legal professionals.